Alerts built on session status miss every retry on a self-hosted Claude Managed Agents server, where a retrying session keeps the status `running` and none is ever marked `rescheduling`. Base the alert on events instead. Watch for `session.error` events and check whether the type of `retry_status` (`RetryStatus` in C# and Go, `retryStatus` in Java and PHP) is `retrying`.